**Q: I came across a Honeycomb plugin in the Claude plugin marketplace on claude.com. What does it actually cover, and why would I add it?**

The Honeycomb plugin bundles skills, agents and workflows for working with Honeycomb observability. Its marketplace listing names five areas: query patterns, production investigations, SLOs (service level objectives), OpenTelemetry instrumentation, and Beeline migration, which means moving from Honeycomb's End of Life Beelines to OpenTelemetry. The listing describes the plugin as "Designed to complement the Honeycomb MCP server," so it is meant to sit alongside that server. For Claude Code, the plugin also includes a `/honeycomb-setup` command that sets up the connection to the Honeycomb MCP server.